**Webhooks or persistent channels for MCP task events**

Webhook-style mechanisms and persistent notification channels were the two delivery options floated for telling a Model Context Protocol (MCP) client about task events proactively, with the choice resting on what the transport could do. The events in mind were a need for input (alongside the `input_required` task status), a milestone or important state transition, and completion or failure. SEP-1686, created 2025-10-20, listed this idea as push notifications under future work and did not include it in the accepted design. Binding requirements come from the current MCP specification rather than that historical proposal.